**Q: I'm new to administering Claude. A colleague said I can download our organization's events as a spreadsheet. Is that the Compliance API, and where do I find it?**

Your colleague is describing the audit log export, which is a separate feature from the Compliance API. In claude.ai, open **Organization settings** and go to the **Data and privacy** page at https://claude.ai/admin-settings/data-privacy-controls. From there, owners and primary owners can download a CSV of organization events, so check whether you hold one of those roles. The Compliance API is the programmatic route: code sends requests to endpoints under `/v1/compliance/*`, such as the Activity Feed, which returns activity records as JSON.